The figure 87.0% is the share of its English score that Claude Haiku 5.5 keeps in Yoruba, its lowest reported language. At the upper end, that model reaches 98.1% in both Spanish and Portuguese (Brazil). For Claude Sonnet 5.6 the low point is again Yoruba, at 95.0%, and the high point is Spanish, at 99.2%. Each percentage is measured against the same model's English result, and Anthropic obtained them on the multilingual Global-MMLU benchmark.